**From a laptop demo to real users**

Samuel administers workplace tools at a design firm. A developer shows him room booking through Claude working on her own computer and asks to open it to staff on Monday. He needs a checklist for saying yes.

The MCP specification supplies one: it requires four protections of every MCP server, and they belong in place before real users connect. The server must validate inputs, so a value such as hour 99 is refused. It must control access, so only people allowed to book rooms can book them. It must rate limit tool calls, so one caller can't book every room. And it must sanitize outputs, so that data from the API, such as a room name, can't pass instructions to Claude. Samuel asks the developer to show all four before launch.